**Reading `get pods` after stopping a compromised Claude Enterprise MCP tunnel on Kubernetes**

The Helm stop sequence ends with a verification command. Run the sequence as soon as an Owner has archived the tunnel. It cuts open calls, and running it ahead of the archive risks leaving an attacker's tunnel client as the only one connected.

```bash
kubectl delete deployment,replicaset -n mcp-tunnel -l app.kubernetes.io/instance=mcp-tunnel --cascade=orphan
kubectl delete pod -n mcp-tunnel --grace-period=1 \
  -l app.kubernetes.io/instance=mcp-tunnel,app.kubernetes.io/component=gateway
helm uninstall mcp-tunnel -n mcp-tunnel
kubectl -n mcp-tunnel get pods
```

Compare the last command's output with this table:

| Listed pod | May it stay? |
|---|---|
| `mcp-tunnel-setup` pods of a failed setup Job | Yes, until you delete the stored credentials |
| Finished pods of the `mcp-tunnel-cert-renew` CronJob | Yes, with Argo CD only |
| Any other tunnel pod | No, run the commands again |

The deployment tool changes the sequence slightly:

- **Helm:** run all four commands.
- **`kubectl apply`, including Kustomize:** drop the `helm uninstall` line.
- **Argo CD:** turn off automated sync before the first command, and drop the `helm uninstall` line.

Argo CD and `kubectl apply` installs use the Helm instructions throughout the response wherever their own tool has none.

One task may be left over when the stack is down. The log files saved earlier can hold sensitive data and must reach a safe system. If that copy was postponed so that the stop wouldn't be delayed, make it now.